**Who stores and who reviews retained Claude requests on Amazon Bedrock**

Two end customers of the same platform can have their retained requests handled by different parties. A platform here is a company serving Claude to its own customers through Amazon Bedrock, and the difference depends on Enterprise Frontier Safeguards (EFS).

Consider end customer A, who uses EFS. A's retained prompts and responses stay in storage that the customer controls: an S3 bucket and a KMS key saved on A's Bedrock project. When automated review finds possible misuse, it produces a Safety Case. On Bedrock a Case comes as a file and in no other form. The file appears under `review-cases/` in the bucket and lists the flagged transcripts. To be alerted when a new Case arrives, use S3 event notifications. The holder of the bucket then has 7 calendar days from the Case's arrival to investigate and save a response as `review-responses/CASE_ID.json`.

End customer B doesn't use EFS. B has no need of a project, and the platform sends only B's user profile ID, which identifies B to Anthropic. If B's requests are retained, both the storing and the reviewing are done by Amazon.

| | A (EFS) | B (no EFS) |
| --- | --- | --- |
| Retained requests are stored | In customer-controlled storage | By Amazon |
| Review | Automated review raises Cases, and the bucket holder answers them | Amazon reviews retained requests |

A's arrangement carries an upkeep duty. If the key or bucket becomes unavailable, access should be restored within 24 hours. After that, end customers who use that bucket and key can lose access to the models that EFS covers.